`reference/slide-templates.md` is one of the reference files of the pitch-deck skill, which populates investment banking PowerPoint templates and lives in Anthropic's anthropics/financial-services repository. The file gives detailed data requirements, formatting principles and example column headers for each common slide type. The types it covers are Market Definition, Market Sizing/TAM, Competitive Landscape, Financial Summary and Transaction Comparables.